**Paddle plugin for Claude**

Paddle is a plugin listed on the Claude marketplace at claude.com/marketplace/plugins/paddle. According to its listing, the plugin lets Claude read a user's Paddle account data and take actions across three kinds of workflow: pricing, billing, and integration. The listing describes both reading and acting, so the plugin is not presented as read-only. The page carries an "Add to Claude" link.